**One of our MCP servers launches `claude --bare` internally. Our computers follow the Enterprise Admin Console, so where do that child process's requests end up?**

That child `claude` doesn't pick up your console's gateway address. When a hook, MCP server, or credential helper starts `claude` with `--bare` or with another configuration directory, that process sends requests to the address set by the computer's managed settings, the project's settings, or the developer. If none of them sets an address, requests go to the Anthropic API or to the cloud provider's default address.

If the managed settings include `enforceAnthropicSignIn`, the outcome changes: Claude Code refuses that `claude`.